# Total time and silent time: the two clocks in the Anthropic Java SDK

A call to the Claude API can be too slow in two different senses. It can last too long from start to finish, or a streamed response (one delivered in pieces as it is produced) can go quiet in the middle. The Anthropic Java SDK measures these separately.

The first clock limits the whole request. For non-streaming requests it is set to 10 minutes unless changed. The client builder changes it for all method calls, and `RequestOptions` changes it for one call:

```java
import com.anthropic.client.AnthropicClient;
import com.anthropic.client.okhttp.AnthropicOkHttpClient;
import com.anthropic.core.RequestOptions;
import com.anthropic.models.messages.Message;
import java.time.Duration;

// Every method call
AnthropicClient client = AnthropicOkHttpClient.builder()
    .fromEnv()
    .timeout(Duration.ofSeconds(30))
    .build();

// This call only; params is a MessageCreateParams
Message message = client.messages().create(params,
    RequestOptions.builder().timeout(Duration.ofSeconds(30)).build());
```

The second clock measures silence. After a stream has begun, 5 minutes without any data makes it fail. To allow 15 minutes of silence, supply this value as the streaming request's `timeout`:

```java
Timeout.builder().read(Duration.ofMinutes(15)).build()
```

Using `Duration.ZERO` in place of the 15 minutes means that silence is never limited.

The clocks interact in one direction that surprises developers. A whole-request `timeout` applies to streams as well, so `Duration.ofSeconds(30)` ends a stream at the 30-second mark even while data is still arriving. A stream expected to run for several minutes is therefore incompatible with such a short overall limit.